**Do I need a new key or scope to rotate a Claude Tag Bundle's service credentials through the Claude Tag API?**

No new key is needed if you already have an Enterprise Admin API key with the `write:claude_tag` scope; existing keys with that scope can make these changes. On December 22, 2026, the Claude Tag API gained endpoints for managing a Claude Tag Bundle's service credentials, along with its allowed or blocked domains. The endpoints are in beta for Claude Enterprise organizations, and requests require this beta header:

```
experimental-claude-tag-2026-10-21
```